Why can a Claude Enterprise MCP tunnel install hold an incorrect domain? The domain is saved, along with the tunnel ID, during the first run of the install's setup component, and that component has no means of checking the domain it is given. A troubleshooting fix may therefore lead to the ordered steps for correcting the stored domain or ID. For a research preview tunnel, those steps require release 3.0.0 or later.